**How to get started with the Automation Anywhere Code plugin**

These steps cover first use of Automation Anywhere Code, a plugin in the Claude marketplace that works on Automation Anywhere solutions inside your own Control Room by way of its API. As its listing describes it, the plugin can build, run, test and maintain those solutions.

1. **Gather three items.** The plugin's onboarding skill collects your Control Room URL, your username and your API key, so have them ready.

2. **Run the onboarding skill.** This guided setup validates the values that you supply. Its purpose is to connect the plugin's build skill to a real Automation Anywhere Control Room tenant. Setup is done one time per machine, which means a second computer goes through onboarding separately.

3. **Choose your input.** The build skill accepts either a plain-language description of the solution or a design document. Both a PDD (Process Design Document) and an SDD qualify as design documents.

4. **Use the build skill.** It creates the solution directly in Control Room through the API.

5. **Look for a Process in the result.** The listing states that every solution is built inside a Process, an Automation Anywhere object that can contain forms, approvals, decisions and AI agent steps. The stated reason is that a solution built this way can grow.